**Annotated specimen: a rubric for a commercial service tech**

The hiring-screener skill in Anthropic's Small Business plugin includes this sample rubric, a list of job requirements for scoring applicants, written for a made-up company named Okonkwo Mechanical.

```
MUST-HAVE
  EPA 608 Universal certification
  Valid driver's license, insurable record
  Available weekdays 7am-4pm, on-call rotation 1 week in 4

SHOULD-HAVE (weighted to 100)
  35  Commercial rooftop unit experience — install, service, or both
  25  Diagnostic depth on packaged units and splits
  20  Direct customer contact on site
  15  Documented work orders / service records
   5  Controls and BAS familiarity

NICE-TO-HAVE
  Refrigeration experience beyond HVAC
  Spanish
```

**Note on the numbers.** The five should-have weights add up to 100, as the skill requires. The largest is 35, which stays under the cap of 40 on any single criterion. The cap exists because, in the skill's words, above it "the rubric is really a one-question screen, and everything else is decoration."

**Note on how weights are chosen.** The skill tells Claude to make the owner state the trade-off explicitly, on the grounds that the owner is making it either way. Its method is a concrete either-or question, such as whether the owner wants a candidate with five years of commercial rooftop work and no supervisory experience, or one with two years plus three years leading a crew. The skill says an answer of that kind settles weights more quickly than abstract discussion does.

**Note on omissions.** Three familiar items are deliberately missing: a degree, "professional appearance," and a minimum number of years that would shut out a strong two-year tech. The test for each listed item is whether the owner would defend it out loud to the person who was not hired.